**Three edge cases for `source.client` policies**

`source.client`, the app-kind field in Inference hooks requests (Claude Enterprise only), calls for planning around three cases. First, it can be `null` or absent for any app, a mobile one included, and for connection tests, scripts, and scheduled runs, so the AI security server needs a default policy. Second, new values might appear, and an unrecognized one should be handled as `null`. Third, a user controlling a session on their computer from a phone can produce the computer's value, such as `"cli"`.